Ingrid, a DevOps engineer, has typed three follow-up notes while Claude Code works on a deployment script. She wants to send the session off to continue unattended and worries the notes will be lost.

Pressing `←` moves a Claude Code session to the background, and queued messages, meaning those entered while Claude was working, move with it. Claude reads them there in the order she sent them.

Not every queued entry can travel. Commands, `!` shell commands, and some messages, such as one with an IDE selection attached, can't move. If Ingrid presses `←` while one of those is queued, the session stays in the foreground and a notice beginning `Cannot open agents` appears. She has to get that entry out of the queue and press `←` again.